**Q: Must I stand up a whole desktop just so Claude can fill in some online forms?**

No. For work that begins and ends inside webpages, the browser use tool fits better than the computer use tool. It runs without a full desktop environment, and its member tools read the page itself and act on it directly.

The computer use tool (`computer_toolset_20260801`) takes a different approach: it gives Claude screenshots and mouse and keyboard control of a desktop. A quick test is whether the task ever leaves the page. Completing online forms doesn't, so pick the browser use tool for that job, and keep computer use for tasks that need the desktop.